Mei, a startup founder who writes her own backend, sent one prompt asking her agent to audit a whole repository. The reported cost was far higher than she expected from a single request.

Subagents in the Claude Agent SDK explain it. A subagent is a separate agent instance spawned for a subtask, and Claude decides on its own when to spawn one and how many. A subagent can also spawn subagents of its own, so one prompt can grow into a tree of agents. Every subagent makes its own API requests, and those requests count toward the query's `total_cost_usd`, the figure that Mei read from the result message.

To bound the tree, she can cap nesting depth, concurrency, and spend. Those limits work as intended from TypeScript SDK v0.3.219 and Python SDK v0.2.127 onward; on earlier releases, some are missing or default differently.